**Q: I saw `context_limit=12000` in the Claude Cookbook's session memory code. Does that mean Claude can only handle 12,000 tokens, or is that when summarizing begins?**

It means neither. In the Claude Cookbook recipe "Session memory compaction," `context_limit` is a constructor parameter of the Python class `InstantCompactingChatSession`, and 12000 is the demo's default value. It marks the point at which the conversation is compacted, so that it does not exceed model limits.

Compacting here means swapping in the session memory, a summary of the conversation that was already written in the background. The writing of that summary starts earlier and is governed by a separate parameter, `min_tokens_to_init` (default 7500). By the time the conversation reaches `context_limit`, the class only has to swap the prepared summary in.